**`BetaMessage.Content` and `TryPick*` (Anthropic C# SDK, beta)**

`BetaMessage.Content` holds the blocks of a response from the beta Messages endpoint of the Claude API. Its C# type is `IReadOnlyList<BetaContentBlock>`. `BetaContentBlock` is a discriminated union with 18 variants, meaning that each block is one of 18 kinds. The `TryPick*` methods narrow a block to one kind and hand it back through an `out` parameter, as `TryPickCompaction` does for a compaction block.

```csharp
foreach (BetaContentBlock block in resp.Content)
{
    if (block.TryPickCompaction(out BetaCompactionBlock? compaction))
    {
        // compaction is a BetaCompactionBlock here
    }
}
```